**Keeping an in-progress response when backgrounding**

Moving a Claude Code session to the background in the middle of Claude's reply used to discard that reply. The May 28, 2026 release, numbered 2.1.153, ended that loss: the response carried on in the background session. The change applied to the `/bg` command when it was entered while Claude was responding.